**I've heard auto mode no longer honors every wildcard allow rule for shell commands. True?**

It's true from Claude Code 2.1.326. Auto mode ignores some wildcard shell allow rules, for example ones that name no program or that start with `$HOME`, and the safety check decides those commands instead. A second change concerns Windows: auto mode judges wildcard allow rules whose program is a Windows backslash path, so calls matching them can be blocked. Exact rules keep their allow. For rules that start with `.\`, Anthropic's changelog entry for 2.1.326 said it planned to restore them, which was a stated plan and not a change shipped in that version.